Subtracting two timestamps in a decoded token gives the developer of a marina's berth-booking assistant the number 5400. The assistant's logins to the Claude API have been failing with a `401`.

That number is the lifetime in seconds (`exp` minus `iat`) of the assistant's JWT-SVID, the token that Idira Secure Workload Access issues and Workload Identity Federation exchanges for an Anthropic access token. The expected value is `3600` or less, unless the federation issuer's maximum was raised. By default, Anthropic rejects JWT-SVIDs that last longer, and the **Authentication events** tab in the Claude Console names the reason `jwt_lifetime_too_long`.

Either of two changes fixes it. The developer can lower the trust domain's `jwt.token_ttl` to `3600` seconds or less, or raise the issuer's maximum lifetime in the Claude Console.